`Anthropic\Lib\Middleware` is the namespace in the Anthropic PHP SDK that holds both classes for client-side refusal fallbacks. `RefusalFallbackMiddleware` retries refused `->beta->messages` calls on a fallback model, and `BetaFallbackState` is the object created once per conversation alongside it. A file that uses the two imports them as follows:

```php
use Anthropic\Lib\Middleware\RefusalFallbackMiddleware;
use Anthropic\Lib\Middleware\BetaFallbackState;
```